A beta header had been the prerequisite for the 1-hour cache duration, one of the options for prompt caching on the Claude API. Anthropic removed that prerequisite on August 13, 2025. From that date, a request that used prompt caching with the 1-hour duration no longer had to include a beta header for it.